**Six of eight engineers checked for a budget exception**

Eight engineers, ENG001 through ENG008, had their expenses fetched, but `claude-sonnet-4-6` looked up a budget exception for only six. It asked about ENG001, ENG003, ENG005, ENG006, ENG007 and ENG008, and made no such request for ENG002 or ENG004 in that response. This happened in the regular tool calling run of the Claude Cookbook's Python tutorial on Programmatic Tool Calling with the Claude API (November 24, 2025). Finding out whether someone has a custom travel budget in place of the standard $5,000 per quarter is the job of the mock tool `get_custom_budget`.